**`NUDGE_TEXT`: example reminder wording for the advisor tool**

`NUDGE_TEXT` holds the reminder in Anthropic's Python example of the mid-conversation nudge for the advisor tool, a beta Claude API feature that lets an executor model consult a higher-intelligence advisor model. The string tells the executor that it has not yet consulted the advisor and states when it should do so. It is sent as a user message.

```python
NUDGE_TEXT = (
    "You have not consulted the advisor yet. If the task has a non-obvious "
    "design decision or a failure mode you haven't ruled out, call advisor "
    "now before committing to an approach."
)
```